**Admin help desk: "my MCP tunnel's page doesn't look like the compromise steps expect" (Claude Enterprise)**

*I can't find a **Connect tokens** section.*
A missing **Connect tokens** section, a **Beta** badge or a **Beta token** each mean that you carry out the response for a research preview tunnel first. Skip it if those steps are what sent you to the compromise response.

*I see a **Tunnel token**, with no banner and no **Beta token**.*
Your organization doesn't have access to MCP tunnels. What you can do with the token picks your path. If its value can be shown, follow the steps for "This is a beta tunnel." If it can only be rotated, follow the steps for a **Beta token**.

*The banner said "This is a beta tunnel." Do I revoke tokens after archiving?*
No, that tunnel skips the step. For other tunnels, set **Status** to **All** on the **Tunnels** page, open the archived tunnel, and revoke each token under **Setup tokens** and **Connect tokens**. Tell the engineer who runs the stack if a revoke fails.

*The page showed "Use connect tokens for this tunnel."*
That message, or a **Beta token**, matters when a cluster or host could be exposed. In that case, check each tunnel after archiving and before you continue. For a tunnel on a release before 3.0.0, ask your Anthropic account team for the check, and hold off revoking any certificate until then.

*The page lists a token that I don't recognize.*
If each install's CA (certificate authority) fingerprint has been checked and nobody can account for a token or CA on the tunnel, respond to a compromise. The same applies after two failed attempts to revoke a leaked token. When no compromise case applies, use the leaked-token response.